**Small eval budget, lots of Claude model and effort combinations. Must I run them all to find the cheap one?**

You often don't have to. Before spending anything, take the rate card (the price sheet for the models under consideration) and work through the costs on paper. That arithmetic can exclude whole configurations from a cost-reduction search with zero eval runs: if the prices show a configuration cannot come out cheaper than your current one, there is no need to test it. Fix the pricing basis first, meaning the price sheet, whether costs are cache-adjusted, and promotional versus standard rates, so the paper numbers are comparable with later measurements. Your eval budget then goes to the candidates that survive.